**Q: Some of my Claude Code plugin install events show the plugin's name and others don't have it at all. Is the exporter dropping fields?**

The exporter is fine; Claude Code leaves those fields out on purpose. On the OpenTelemetry event `claude_code.plugin_installed`, which Claude Code logs after a plugin finishes installing, three attributes depend on where the plugin came from: `plugin.name`, `plugin.version` and `marketplace.name`. For plugins from third-party marketplaces, they appear only if you set `OTEL_LOG_TOOL_DETAILS=1`:

```bash
export OTEL_LOG_TOOL_DETAILS=1
```

Even with that variable set, `plugin.version` shows up only when the marketplace entry declares a version. If your events without names also carry `marketplace.is_official` set to `"false"`, this rule is the likely explanation.